**Q: Suppose I accept one prompt cache rewrite on the Messages API. Do later turns go back to cheap reads?**

That depends on the change. Anthropic's October 20, 2026 test looked at the following request on Claude Fable 5.1, Claude Opus 5.5, Claude Sonnet 5.5, and Claude Haiku 5.5, with a conversation of about 101,000 tokens in the 5-minute cache. After a top-level effort change, or after 25 tokens were added to the end of the system prompt, the next request read the new prefix (the cached opening part of the prompt), so the rewrite didn't repeat. The request after a mid-conversation system message also read the new prefix. The exception was a new status line at the front of the system prompt, which wrote the whole prompt again.